# Quiz: spot the async mistakes in Python Claude API code

Each exercise uses `client = AsyncAnthropic()` from the Anthropic Python SDK, inside an `async def` function. Find the error before reading the answer.

**Exercise 1**

```python
raw = await client.messages.with_raw_response.create(
    model="claude-opus-5-6",
    max_tokens=1024,
    messages=[{"role": "user", "content": "Hello, Claude"}],
)
message = raw.parse()
```

*Answer.* The last line needs `await raw.parse()`. On the async client, `.with_raw_response` methods give back an `AsyncAPIResponse`, on which `.parse()`, `.read()`, `.text()`, and `.json()` all have to be awaited. The sync client returns an `APIResponse`, whose `.http_response` attribute carries the `httpx2.Response`.

**Exercise 2**

```python
async with client.messages.with_streaming_response.create(
    model="claude-opus-5-6",
    max_tokens=1024,
    messages=[{"role": "user", "content": "Hello, Claude"}],
) as response:
    for line in response.iter_lines():
        print(line)
```

*Answer.* The loop should be `async for line in response.iter_lines():`. That rule also covers `.iter_bytes()` and `.iter_text()`.

**Exercise 3.** A colleague proposes removing the `async with` block from Exercise 2 to reduce indentation.

*Answer.* The block has to stay. `.with_streaming_response` requires a context manager, because that is what reliably closes the response. Sync code writes `with`, and async code writes `async with`.

**Exercise 4.** Inside the `async with` block, the code has only printed a header. Has the body been read, and how would you obtain the message object?

*Answer.* It has not. The body is read when a reading method is called: an `iter_` method for pieces, `.read()`, `.text()`, or `.json()` for everything at once, or `.parse()` for the object that the method returns. For the message, write `await response.parse()`.